So that lines run beneath the component boxes in an SVG architecture map, connections are drawn before nodes, and only nodes in enabled layers are drawn at all. Nodes carry id, label, subtitle (file path), x, y, w, h, layer and color, while connections need from, to and type, with label optional. The playground skill's code map template, in Anthropic's Playground plugin, implements this order in `renderDiagram()`:

```javascript
const connections = [
  { from: 'api-client', to: 'server', type: 'data-flow', label: 'HTTP' },
  { from: 'server', to: 'db', type: 'data-flow' },
  // ...
];

function renderDiagram() {
  const visibleNodes = nodes.filter(n => state.layers[n.layer]);
  // Draw connections first (under nodes), then nodes
  connections.forEach(c => drawConnection(c));
  visibleNodes.forEach(n => drawNode(n));
}
```